The stream-first pattern in Claude Managed Agents fixes the order of two beta calls in the TypeScript SDK: `client.beta.sessions.events.stream` comes first and `client.beta.sessions.events.send` comes second. A stream delivers only the events that occur after it opens, so it has to be live at the moment the `user.message` goes out.

```typescript
const stream = await client.beta.sessions.events.stream(session.id);
await client.beta.sessions.events.send(session.id, {
  events: [
    {
      type: "user.message",
      content: [{ type: "text", text: "Review the auth module" }],
    },
  ],
});
```